Nadia manages purchasing for a restaurant group and fills in the same supplier web forms every week. She would like Claude to handle them but doesn't want to install anything extra.

Claude Cowork's browser actions fit: for tasks that touch websites, Claude can open sites, read pages, click, type and fill forms. On desktop, Claude uses a browser built into the Claude Desktop app by default, with nothing to install. Browser use needs the Claude Desktop app for macOS or Windows open and connected, plus a paid plan.

Her colleague, who already uses Claude in Chrome, sees Claude work in his own browser instead. Either of them can change the preferred browser anytime in Settings > Cowork, and a Cowork session can also run directly in the Chrome side panel. Cowork's agentic nature and internet access carry unique risks.